Hosts on a homestay-listing site approve the Claude login, land back on the site, and hit an error: the server can't find the random values it saved a moment earlier. The site keeps everything in one session cookie marked `SameSite=Strict`, and the developer is about to loosen it.

Sign in with Claude doesn't require that. At the button click, the back end stores `state`, `nonce` and a PKCE code verifier (three per-sign-in random values) with the browser session. The cookie that ties those values to the browser must arrive on the redirect from `auth.claude.com`, so that cookie needs `SameSite=Lax`. It can be a cookie of its own.

The developer adds a second, `Lax` cookie for the sign-in values and leaves the main session cookie `Strict`. As a Beta Service, Sign in with Claude may change its behavior during the beta.